# Design note: mirroring a memory store without downloading every document

**Goal.** Keep a local index of a memory store in step with the Claude API. A memory store holds memories, which are text documents at paths, and the beta List Memories endpoint (`GET /v1/memory_stores/{memory_store_id}/memories`) lists them.

**Available data.** An item with `type: "memory"` (`BetaManagedAgentsMemory`) has `id`, `path`, `content`, `content_sha256`, `content_size_bytes`, `memory_store_id`, `memory_version_id`, `created_at` and `updated_at`. IDs look like `mem_011CZkZ9X2dpNyB6YbtxvB6e`, and version IDs look like `memver_011CZkZBJq5dWxk9fVLNcPht`.

**Decision 1: scan in the basic view.** The `view` query parameter decides whether `content` is included. The default, `basic`, returns it as `null`. The alternative, `full`, includes the text but holds a page to 20 items at most. The scan does not need the text, so it stays on `basic`.

**Decision 2: compare hashes.** Both `content_sha256` and `content_size_bytes` are always set, whichever view is used. The index stores them for each memory and compares them on the next scan. A difference shows that the content changed, with no content fetched to find that out.

**Decision 3: key the index by `id`.** A memory keeps its ID when its path changes. Keyed by path, a moved document would look like one removal and one addition. Keyed by ID, it shows up as the same record with a new `path`. The ID is also what the API takes to retrieve, update or delete a memory, so the mirror can retrieve just the memories whose hashes differ.

**When `view=full` fits.** The first load needs all of the text, so listing with `view=full` in pages of up to 20 suits that step.